A car-rental agent is being refactored. Until now its Java code streamed Claude's reply, examined each tool call and invoked the booking function itself. The team is moving to the Anthropic Java SDK's tool runner, the helper that executes tools automatically, and a reviewer asks where the old validation step should go.

The answer depends on who runs the tool:

- **Code that runs tools itself** checks `stopReason()` and the input before making the call, because tool input that was cut off or isn't valid JSON comes back as `{}`.
- **Code using `toolRunner.streaming()`** puts the check inside the tool. The runner skips a call that `max_tokens` cut off, but it executes one whose input is invalid JSON.

After the refactor, the booking function should begin by verifying that the pickup date and vehicle are present, and decline to book when they are missing.